**Q: Some regulators I follow don't publish RSS at all. I assumed the reg-feed-watcher skill would just notice when their web pages change. Does it?**

It doesn't: web-page change detection is not currently built in, according to the reg-feed-watcher source catalog in Anthropic's claude-for-legal regulatory-legal plugin. The catalog names three ways to monitor a regulator or other publisher that has no feed or has retired its RSS. The first is web-page change detection, with that limitation. The second is email newsletter forwarding, which requires a Gmail/Outlook MCP integration. The third is manual checking through the reg-feed-watcher "manual entry" path. The catalog notes that some important sources fall into this feedless group, so one of the three methods is needed to cover them.